**Q: I expected role access to a connector to be a simple yes or no. What are all these `permission` values?**

In the List Connector RBAC Roles response (beta Connectors API, Claude Enterprise organizations only), each RBAC Role's entry has a `permission` with one of five values:

- `allow`: members need not approve each tool call.
- `ask`: members approve tool calls.
- `blocked`: the role does not grant the connector.
- `custom`: the role grants some of the connector's tools individually.
- `unknown`: the endpoint did not read the role's grants.

So `allow` and `ask` differ in whether tool calls need approval, while `custom` means the grants are per tool. Only `blocked` says the role lacks a grant; `unknown` carries no verdict, and the List RBAC Role Permissions endpoint lists that role's grants.